**Why prompts and responses are retained with Claude Code's default Opus model on Amazon Bedrock**

Prompts and responses that Claude Code sends through Amazon Bedrock to its default Opus model are retained unless Anthropic or AWS has confirmed the account for zero data retention with that model. Without such a confirmation, the model is usable only under an Amazon Bedrock data retention mode. The model under this rule is Claude Opus 5.6, the default wherever the AWS region offers it, and the category it belongs to is called Covered Model.